One hundred operations per day, per user, with the count returning to zero at 00:00 UTC: that cap spans every Meeting or Webinar ID a given user hosts on Zoom. The operations it governs are creating and updating meetings and webinars through the API. The Zoom Plugin, a Claude plugin for building and debugging Zoom integrations, lists it among the special per-user limits in its REST API rate-limits reference.